**Q: I want users to see what my Claude Sonnet 5.6 agent is up to between tool calls, but a reasoning summary is more than my status panel needs. Is there a lighter option?**

Yes: set `display` to `"updates"` in the thinking configuration of your Messages API request. Claude Sonnet 5.6 then returns only a summary of each progress update, the notes that it writes between tool calls, without summaries of its reasoning.

This value is gated by a beta header, so the request must also send `thinking-display-updates-2026-08-18`. To show the result, render `text` blocks and non-empty `thinking` blocks in the order they come in. The other value, `"summarized"`, is the fuller choice, returning reasoning summaries alongside the progress updates.